An agent that learns from human corrections raises the question of which feedback it should learn from and which it should ignore. Warp has an approach to evaluating such feedback signals and making that decision, and it shares the approach as frameworks that other teams can adopt. They are covered in the on-demand claude.com webinar "How Warp builds self improving agents on Claude".